**Logging only the rules that load partway through a session**

Camille, a mobile developer, logs instruction files with a Claude Code `InstructionsLoaded` hook, a handler that runs when a `CLAUDE.md` or `.claude/rules/*.md` file is loaded into context. Every session writes the same startup files to her log, burying what she cares about: files that load later as Claude moves through the project.

A matcher filters which events run a hook, and for `InstructionsLoaded` it runs against `load_reason`, the field that explains why a file was loaded. To fire only for lazy loads, Camille sets this in her hook entry:

```json
"matcher": "path_glob_match|nested_traversal"
```

For the opposite view, this value fires for files loaded at session start:

```json
"matcher": "session_start"
```

Note that the matcher is compared with the reason for the load, not with the file's name.